`subject_prefix`, inside a federation rule's `match` block, selects which SPIFFE IDs a Workload Identity Federation rule accepts for Claude API access. For Idira Secure Workload Access (SWA), set it to the workload's full SPIFFE ID so the rule stays narrow. A `*` belongs in the value only when part of the ID changes.

```json
"match": {
  "subject_prefix": "spiffe://prod.example.com/k8s-nodegroup/ns/my-namespace/sa/my-service-account",
  "audience": "https://api.anthropic.com"
}
```